**Users, Meetings and Webinars in the Zoom GraphQL API**

Users is the only entity in the beta Zoom GraphQL API that has full support for both queries (reads) and mutations (writes), according to the GraphQL reference in the Zoom plugin, a partner-built plugin in Anthropic's knowledge-work-plugins repository. Meetings and Webinars are one step behind. Each can be queried fully, but the reference marks mutation support for both as partial.